`user_actor` is the `type` value of an `actor` object that represents a user within the organization in a List Effective Spend Limits response (`GET /v1/organizations/spend_limits/effective`, a beta Claude API endpoint for Claude Enterprise organizations only). The object also carries `user_id`, `name`, `email_address` and the boolean `deleted`:

```json
{
  "deleted": true,
  "email_address": "email_address",
  "name": "name",
  "type": "user_actor",
  "user_id": "user_01WxYzAbCdEfGhJkMnPqRsTu"
}
```

`name` and `email_address` are null when the account is unavailable or deleted, while `deleted` is true only for deleted accounts.